**Troubleshooting: events that fail or do nothing during a Managed Agents outcome**

These entries apply to Claude Managed Agents (beta) sessions running an outcome, a rubric-graded task started with `user.define_outcome`.

**Symptom: a `user.message` sent mid-outcome returns a 400.**
Look at the session's stop reason. Steering messages are normally allowed, but two states accept nothing except settle events: `requires_action`, where the session is waiting on the client, and `budget_reached`, where it is paused at its session budget. Async tools relax the first case. In a session that uses them, a steering `user.message` usually goes through at `requires_action`, though "usually" means the client should still handle a rejection.

**Symptom: the next `user.define_outcome` returns a 400.**
The same two states reject a chained outcome. The async tools exception concerns the steering `user.message`.

**Symptom: `user.interrupt` was accepted, yet the outcome is still active.**
Ordinarily an interrupt pauses the current outcome, records `result: "interrupted"` and leaves the session `idle`. While the session is paused at its budget, however, the interrupt is accepted and then ignored. No error appears, and the outcome remains active.

**Checking which case applies.** Retrieve the session with the Python SDK and print the recorded results:

```python
session = client.beta.sessions.retrieve(session.id)
for ev in session.outcome_evaluations:
    print(f"{ev.outcome_id}: {ev.result}")
```

Output has the form `outc_01a...: satisfied`, with one line per entry. An interrupt that took effect marks the outcome's result as `interrupted`.